`effort` on Claude Opus 5 governs thinking volume. It does not govern the visible length of the response, and changing the level is not a reliable way to get shorter answers from this model. Length belongs in the prompt. The Python Messages API call below asks for brevity in the user message and sets effort separately:

```python
client = anthropic.Anthropic()

response = client.messages.create(
    model="claude-opus-5",
    max_tokens=4096,
    messages=[{"role": "user", "content": "In three sentences, explain database indexing"}],
    output_config={"effort": "medium"},
)
```